**Questions and answers: telling server tools from client tools on the Claude API**

*What counts as a server tool?*
It is a tool that Anthropic runs on your behalf, with web search and web fetch as examples. All server tools on the Claude API share five mechanics: the `server_tool_use` block, continuation after `pause_turn`, turns that mix server and client tools, Zero Data Retention (ZDR) eligibility, and domain filtering.

*And a client tool?*
Any tool that your own code executes and that produces a `tool_use` block is a client tool. Tools you define yourself belong here. So do Anthropic-schema client tools such as the Bash tool, because your code still does the running.

*How do I recognize a server call in a response?*
Look at the block type and the ID. A server call arrives as `server_tool_use`, and its `id` begins with `srvtoolu_`, which separates it from client tool calls:

```json
{
  "type": "server_tool_use",
  "id": "srvtoolu_01A2B3C4D5E6F7G8H9",
  "name": "web_search",
  "input": { "query": "latest quantum computing breakthroughs" }
}
```

*Should I answer that block with a `tool_result`?*
No. The API executes the tool internally, and the outcome follows in the same assistant turn as a result block, such as `web_search_tool_result` for web search. The call and its result are linked through `tool_use_id`.

*Why do I sometimes see the call but no result?*
One cause is that Claude called one of your client tools at the same time. The response then ends with `stop_reason: "tool_use"` and shows the `server_tool_use` block without its result. The API runs the server tool after your next request returns the `tool_result` blocks for the client calls.